**Q: What do I actually get back when I run `/ip-legal:infringement-triage` on a patent matter?**

For a utility patent, the patent mode output has four parts: claim charts, element flags, defense flags, and routing to patent counsel. The skill, which belongs to the ip-legal plugin in Anthropic's claude-for-legal repository, borrows its format from the `fto-triage` skill, the plugin's freedom-to-operate triage. The format is the same, with "accused product" substituted for "own product," so `fto-triage` is where the full output structure is laid out. The patent mode is described as the mirror image of the FTO skill. The memo is labeled as a triage and makes no finding of infringement or non-infringement.